**On a role grant event, how can I tell whether access went to one employee, a whole group, or someone outside the company?**

Check `target_type`. In the Claude Compliance API feed (`GET /v1/compliance/activities`), both `role_assignment_granted` and `role_assignment_revoked` activities use this field for the kind of grantee that received or held the role. Example values are "organization_member", "group", "organization", "account" and "email". Two of those need explaining: "account" means an account outside the organization, and "email" means an invitee identified by email address. The field is an optional string that may be `null`, and those five values are examples, so write your parser to tolerate an absent field or a value it hasn't seen.